**Getting AWS credentials onto a macOS or Linux SSH host**

A macOS or Linux machine that runs a Claude Desktop Code session over SSH needs a credential for Claude Platform on AWS. For deployments that authenticate with AWS sign-in or an AWS profile, the route depends on the app version. Before Claude Desktop 20.12914.0, a launcher has to supply the credential to the host. From 20.12914.0 onward, each user signs in to AWS on every such host.